**`path` in `anthropic_beta_memory`**

`path` is a read-only attribute of the `anthropic_beta_memory` data source in the Anthropic Terraform provider. It is the hierarchical location of a memory, a text document, within its memory store. Every path begins with `/`, is case-sensitive and is unique within the store. The maximum length is 1,024 bytes.

```
/projects/foo/notes.md
```